Dmitri has corrected his username and key in Claude Desktop and signed in again, yet the remote server still turns him away. He is about to write to its administrator with nothing more than "it doesn't work."

When a remote machine keeps refusing a Claude Desktop SSH login, send its administrator three things: your username, the output of `ssh -v` for that connection, and the fingerprint of any key that you sign in with.

To print the fingerprint, Dmitri runs this in a terminal on his own computer, not on the server:

```bash
ssh-keygen -l -f ~/.ssh/id_ed25519.pub
```

He replaces `~/.ssh/id_ed25519.pub` with his own key file. For the `ssh -v` output, he adds `-i` with his key and `-p` with his port if those fields are filled in, followed by the **SSH host** value.